Spending 90% more time in the app, staying with it longer and getting more quiz questions right with continued study: these are the patterns a note-taking company found among students using its AI study tool. The company is Notability, the tool is the Claude-powered Notability Learn, and the findings come from Notability's own analysis. Matt Todd, Senior Engineer, noted that students who choose Learn start out more motivated than the typical person who opens a note.